# A one-sentence shortcut without its own file

Jonah mentors interns who open unfamiliar repositories every week. He wants a quick way for them to get a summary in Claude Code, and a separate file for a single sentence feels like clutter.

A Claude Code plugin can define a command, a prompt the user runs by name, inline in its manifest at `.claude-plugin/plugin.json`:

```json
{
  "name": "my-plugin",
  "commands": {
    "about": {
      "content": "Summarize what this repository does in three sentences.",
      "description": "Summarize the repository"
    }
  }
}
```

This creates `/my-plugin:about` with no Markdown file, because `content` holds the prompt text. Jonah loads the plugin and runs `/my-plugin:about` in the session to confirm that it loaded. Setting the `commands` key has a side effect he should know: Claude Code reads the key instead of scanning the `commands/` folder.